**Filling in the `str_replace` branch of my handler**

*Python. Claude API text editor tool. The `case "str_replace":` branch is still `pass`. What goes there?*

Call a function that counts matches before it changes anything:

```python
def safe_replace(file_path, old_text, new_text):
    """Replace text only if there's exactly one match."""
    with open(file_path, "r", encoding="utf-8") as f:
        content = f.read()

    count = content.count(old_text)
    if count == 0:
        return "Error: No match found"
    elif count > 1:
        return f"Error: Found {count} matches"
    else:
        new_content = content.replace(old_text, new_text)
        # Write ? for invalid Unicode, since an error here would leave the file empty
        with open(file_path, "w", encoding="utf-8", errors="replace") as f:
            f.write(new_content)
        return "Successfully replaced text"
```

It reads the file as UTF-8 and computes `content.count(old_text)`. Zero matches and more than one match each return an error string, and the file is replaced and written only for exactly one match. Pass the command's `old_str` and `new_str` as `old_text` and `new_text`.